A DevOps engineer wants build results posted to Zoom chat under each developer's name. Her notes hold only a bare path for trading a sign-in code for access, and she isn't sure which address handles which step.

The API Selection Guide in the team-chat skill of the partner-built Zoom plugin, in the anthropics/knowledge-work-plugins repository, gives two full URLs. Token exchange goes to `https://zoom.us/oauth/token`, and the user consent step stays at `https://zoom.us/oauth/authorize`. The guide lists "OAuth token endpoint is `/oauth/token`" among its misconceptions.

Posting as a user means the Team Chat API and its `authorization_code` flow, so she needs both addresses. First she redirects the developer to the consent page:

```javascript
const authUrl = `https://zoom.us/oauth/authorize?response_type=code&client_id=${CLIENT_ID}&redirect_uri=${REDIRECT_URI}`;
```

She then exchanges the returned code for an access token at `https://zoom.us/oauth/token` and uses that token to send messages.